A logistics company runs its dispatch service in Go, its customer portal in PHP and a new routing engine in Rust. The architect wants all three to call Claude and assumes that only the most popular languages get official clients, so she has budgeted time for custom wrappers.

Anthropic's client SDKs cover all three languages. They are general-purpose clients for the Messages API, available for Python, TypeScript, C#, Go, Java, PHP, Ruby and Rust. The Rust SDK is in beta, which she should note when planning the routing engine. These SDKs also reach beyond the Messages API. They cover Claude Managed Agents, which runs agents in Anthropic's managed infrastructure, and most of the Admin API. Admin API coverage is partial, so she should confirm that a particular administrative operation is included before depending on an SDK for it.